Two code paths in a smart-home dashboard lean on Claude. One asks for a room summary as JSON, and the other lets Claude call a `set_thermostat` tool with exact arguments. The developer keeps a separate checklist of allowed schema keywords for each path and wonders whether that double bookkeeping is needed.

One checklist is enough. Structured outputs on the Claude API cover both cases: JSON outputs shape Claude's answer, and strict tool use, switched on with `strict: true` on a tool, shapes tool inputs. Both accept standard JSON Schema with some limitations, they share those limitations, and they use the same grammar pipeline. For example, `oneOf` returns a 400 error in either path.

The difference to track is the model. Some rules and limits differ on Claude 5.5 and earlier models, so the checklist should record which model the dashboard calls.